**One file, two storage systems**

Each file handled by a self-hosted Claude Managed Agents server is split between two systems that you provide. Name, size, and owner go into the database. The contents don't: they are kept in a bucket or a directory, called the file store. A copy of the database alone therefore describes the files without containing them. This arrangement applies once you turn on the Files API.